# Choosing an activity type filter for the Claude Compliance API

The endpoint `GET /v1/compliance/activities` in the Claude Compliance API lists activities for the authenticated tenant. Its `activity_types[]` query parameter narrows the list by type and cannot be combined with `exclude_activity_types[]`. The guide below matches a question to the type that answers it.

**Who can see a project after its sharing changed?** Filter on `claude_project_sharing_updated`. Its `audience` array holds entries whose `type` is `"public"` or `"organization"`, and the second means that members of the owning organization can see the project. When the array is empty, only the user who created the project can see it.

**Was a project opened in full or only previewed?** Use `claude_project_viewed`. The boolean `preview_only` tells whether only the project's summary metadata was viewed rather than the full project. It is optional and can be null.

**Which projects were reported?** Ask for `claude_project_reported`, which names the project by its tagged `claude_project_id`, an ID such as "claude_proj_01HX...".

**Did an attempt to remove a project file fail?** Select `claude_project_file_deletion_failed`. It carries `claude_project_id`, and its optional, nullable `claude_file_id` (for example "claude_file_01HX...") identifies the file that was not deleted.

**Was the SAML identity provider (IdP) configuration of a public sector organization updated?** Choose `claude_pubsec_identity_configured`. It reports the booleans `idp_saml_config_updated` and `magic_link_toggled`, plus `magic_link_enabled`, a boolean that may be absent or null.

A request for reported projects looks like this:

```http
GET /v1/compliance/activities?activity_types[]=claude_project_reported
```

A page of results can hold fewer than `limit` activities while `has_more` is `true`, so paging should continue until `has_more` is `false`.